Gareth is a construction estimator who keeps bid documents together per job. He wants Claude to draw on a specific job's materials and put the finished estimate back in the same place, without his explaining every time where things live.

In Claude Cowork, he selects Work in a folder in the chat bar. That choice sets the working location, meaning the place Claude reads context from and saves finished work back to. Two kinds of location are available. One is a folder on his computer, which applies in the Claude desktop app. The other is a Project, which holds its own files, instructions, and memory across sessions and is created from Projects in the sidebar. Since Gareth's bid documents are on his laptop, he opens the desktop app and picks the job's folder.